A plugin skill in Claude Cowork, such as /review from the Commercial Legal plugin, is a starting point. You can customize it with your own practices and expertise, or save the work you've done as a skill of your own. After triaging a non-disclosure agreement (NDA), for example, you can ask:

```
Make what we've done in this task so far into a skill, or edit the /review skill with my feedback.
```

A few minutes of conversation is enough, and the skill runs with your standards from then on.